Only certain roles can ask Anthropic for approval to offer Claude-based security work to customers. On a Claude account the person must be an Owner or Primary Owner, and on a Claude Console account the person must be an Admin. In either case the account needs prior approval for the Cyber Verification Program (CVP). The request is called an external use application, and it covers a managed service or a constrained product. A company whose customers would prompt the model directly has an unconstrained product and can't apply yet.